Among its tools, the Restream live streaming plugin for Claude has four that relate to channels and the user's account:

```
list_channels
check_channel_api_access
check_event_channels_activation
get_current_user
```

Three of the names mention channels: one lists them, one checks a channel's API access, and one checks channel activation for an event. The fourth, `get_current_user`, refers to the current user. Each is named on the plugin's Claude marketplace page.